**Is there infrastructure-as-code support for Claude in Slack?**

*Asked by a platform engineer:* Does Anthropic ship anything for declaring Claude's Slack setup in HCL, or must I script raw HTTP requests?

*Answer:* You can use HCL. Anthropic's Terraform provider has a family of resources named `anthropic_beta_claude_tag_*`, including `anthropic_beta_claude_tag_slack_channel` and `anthropic_beta_claude_tag_slack_workspace`. With them you declare the settings of Slack channels and workspaces, or import ones that already exist, and the resources make the Claude Tag API calls for you.

Check eligibility first. The Claude Tag API underneath these resources is in beta, under the beta header `experimental-claude-tag-2026-10-21`, and only Claude Enterprise organizations can use it.